# Line by line: a Python script that checks which Agent Skills exist

Agent Skills add specialized expertise to Claude, for example producing spreadsheets. Before writing a request that depends on one, you can ask the Skills API, part of the Claude API, what is available. This walkthrough uses the Python SDK and authenticates with an API key, the alternative to signing in through the `ant` CLI.

## In the shell

Create an API key, then export it:

```bash
export ANTHROPIC_API_KEY="sk-ant-..."
```

The SDK reads `ANTHROPIC_API_KEY` automatically, and so does `ant`. Run the script from this same shell, because the export holds only for the current session.

## In Python

The excerpt assumes that imports and client setup come earlier in the file.

```python
skills = client.skills.list(source="anthropic")

for skill in skills.data:
    print(f"{skill.id}: {skill.display_name}")
```

- **`client.skills.list(...)`** calls the Skills API to list Skills.
- **`source="anthropic"`** asks for the Anthropic-managed ones.
- **`skills.data`** is the attribute that holds the returned Skills, so the loop runs over it.
- **`skill.id`** is the identifier of a Skill.
- **`skill.display_name`** is printed after the colon on each line.

## Reading the result

Four Skills appear: `pptx`, `xlsx`, `docx` and `pdf`. A developer planning an Excel export can confirm here that `xlsx` is on the list, and one planning slides can look for `pptx`.